Imani, a front-end designer, built a seating-chart view for an event planner's AI assistant. Opened directly in her browser, the page is styled and the buttons work. Shown inside the chat host, it appears without its separate stylesheet and script.

The cause lies in how MCP Apps (interactive UIs served over the Model Context Protocol) are displayed. The UI resource of an MCP App is rendered in a secure iframe whose CSP (Content Security Policy) configuration is deny-by-default. An app that has CSS and JS assets therefore has two options: configure CSP, or bundle the assets into the HTML with a tool like `vite-plugin-singlefile`.

Imani picks bundling. She adds the plugin to `vite.config.ts`, runs the build, and serves the single HTML file it produces:

```typescript
import { defineConfig } from "vite";
import { viteSingleFile } from "vite-plugin-singlefile";

export default defineConfig({
  plugins: [viteSingleFile()],
  build: {
    outDir: "dist",
    rollupOptions: {
      input: "mcp-app.html",
    },
  },
});
```